**Q: I'm writing a nightly cleanup script for Claude Managed Agents that calls `.archive()` on old stuff. I can unarchive anything I need later, yes?**

No. Archiving is permanent for every Managed Agents resource, and no unarchive operation exists.

An archived agent, environment, session, vault or credential becomes read-only. An archived memory store stops accepting writes.

Because none of this can be reversed, `.archive()` should not be a routine cleanup step for sessions, or for production agents, environments, vaults or memory stores. Take it out of the nightly script for those resources. Archive or delete one only on an explicit request to do so, and apply the same rule to any coding assistant or automation acting for you.